# Worked example: reading a replay after a rename

Suppose a developer runs Claude Code with the Replay Theater mod, a plugin from anthropics/claude-code-playground that lets a user step through the last turn's file edits:

```bash
claude --plugin-dir ./replay-theater
```

The developer asks Claude to "rename the function greet to welcome everywhere". Imagine that the turn includes five Edit calls: a subagent makes one of them, and the developer denies another. When the turn ends, the developer types `/replay`.

**How many steps appear?** All five do. Replay Theater records an edit at the moment the tool is called, so the denied edit is in the replay, and an edit that failed would be there too. The subagent's edit is counted as well, because edits made by subagents are folded into the main turn's replay.

**What does a step contain?** Each of these is an Edit call, so its diff runs between `old_string` and `new_string`. The developer sees the replaced text and its replacement but not the whole file, and no line numbers from the file are displayed. Finding the spot means opening the file itself.

**Is the replay proof of what is on disk?** It is not. The denied step never changed its file, yet it shows in the pane with the others. The replay lists the edits that were attempted through tool calls.

**Can it be read later?** That depends on the session. The replay lives in memory for the current session only, so restarting Claude Code or reloading the plugin loses it. Within the session, it stays available until the next turn that edits files.